**Path B: creating a new project in riv2025-long-horizon-coding-agent-demo**

Path B in the CLAUDE.md of Anthropic's archived riv2025-long-horizon-coding-agent-demo repository is interactive creation of a build plan for a new project. Claude Code is instructed to ask what the app does and who it is for, which tech stack the user prefers, and what key features, pages and data models it needs. It then reads `prompts/BUILD_PLAN_TEMPLATE.md` for the skeleton structure and generates `prompts/{name}/BUILD_PLAN.md` from the answers. The plan is shown to the user and revised until approved. Two further files are optional: `prompts/{name}/EXAMPLE_TEST.txt` and `prompts/{name}/DEBUGGING_GUIDE.md`.